Monday morning, an engineering manager faces notes from three meetings, a full inbox, a task list and several long chat threads. His question is simple: which of these should he deal with first?

Asana Dash is the Asana feature aimed at that question. Asana's Claude Marketplace listing says that Dash surfaces priorities across four kinds of material: meetings, emails, tasks, and conversations. The purpose, per the listing, is that users know what needs their attention next. The manager's morning pile consists of those same four kinds, and Dash draws its priorities from across them.

Dash is one of the capabilities listed for Asana, which appears on the Claude Marketplace as an agentic work management platform powered by Claude.